**We run Claude Fable 5.1 on Google Cloud's Agent Platform. Where does the 30 days of retained data live, and whose setup instructions do I follow?**

It stays within your Google Cloud environment, and you should use that platform's documentation for the enablement steps. Amazon Bedrock works the same way: retained data remains in the cloud provider's environment, and Bedrock's documentation has the steps.

The arrangement differs on the Claude API, where Anthropic handles the retained data. Claude Platform on AWS belongs in that group, not with Bedrock.

Claude Fable 5.1 is a Covered Model, one that requires 30-day data retention unless your organization qualifies to use it with zero data retention. That requirement follows the model to every platform that offers it; only the location of the data changes.